**"this credential's audience isn't registered as a gateway" (Claude Tag)**

The HTTP 403 reason "request blocked: this credential's audience isn't registered as a gateway for this organization" appears in Claude Tag when a gateway was removed from the **Gateways** table but its connection is still in a bundle. Claude can't get a token for an address that isn't registered. To keep the gateway, register the same address again with **Connect a gateway**. To drop it, delete the connection from its bundle.